The integration-management skill, the post-closing M&A tracker in Anthropic's corporate-legal plugin, does not track earn-out performance. Earn-out milestones and payment dates do appear in its tracker, but only as reference dates, and their owner is set to finance. The skill explains the limit in one sentence: "The business drives the numbers."